The renamed-folder prompt in Claude Desktop (macOS 14 or later) asks whether a connected folder should stay connected after a rename or move. It appears the next time Claude runs a shell command in a session that uses the folder. Organizations that host sessions on their own servers have a different trigger: there, the prompt comes up when Claude can't list, read, or save files in the folder.